**Pull requests show the plan, the default branch executes it**

An open pull request should reveal how Claude Managed Agents resources would change while leaving them untouched, which `ant apply --dry-run agents environments` does. Real changes wait for a push to the default branch, because there the merge counts as approval. Only that trigger runs `ant apply --yes agents environments`, followed by a commit of `claude-lock.json`, the file of recorded resource IDs. This is the CI pattern for the Anthropic CLI's `ant apply` (2.18.0 or later) in the user's own repository.